Linear has a 10-second window, and a bridge to Claude Managed Agents meets it by posting a "thought" while the session works. The bridge holds no state: when an `AgentSessionEvent` arrives, it saves the Linear session and organization IDs in session `metadata`, and the `session.status_idled` webhook retrieves them to deliver the comment. Stop in Linear interrupts the session. The app installs via Linear OAuth with `actor=app` and belongs to whichever workspace installs first. This Bun webhook bridge on Linear's Agent Platform, replying to `@mentions` and assignments, is the `linear/` quickstart.